A red test is blocking Mei's pull request, and the stack trace points into code she did not write. She assumes she must track down the faulty line herself before an assistant can be of any use.

The primary workflow in Claude Code runs the other way: the user describes the symptom, and Claude investigates and proposes a fix. Mei does not need a diagnosis, only the error. With the repository open in Claude Code, she uses this prompt and puts the test's error output in place of the placeholder:

```
This test is failing: <paste the error>. Find the cause and fix it.
```

Claude reads the project's files on demand as it looks for the cause. If Mei is in manual mode, where Claude asks before changing a file, she sees the proposed fix as a diff and can accept or reject it.